The `container` request parameter lets you recover a file that Claude saved in the wrong place while using the Claude API's code execution tool. Only files in `$OUTPUT_DIR`, the directory captured after each Bash command, are returned, but a file written elsewhere still exists in the container. Send the earlier response's container ID and ask Claude to copy the file over:

```json
{
  "model": "claude-opus-5-6",
  "max_tokens": 4096,
  "container": "<container id from the earlier response>",
  "messages": [
    {"role": "user", "content": "Copy /tmp/report.pdf into $OUTPUT_DIR and list that directory."}
  ],
  "tools": [{"type": "code_execution_20250825", "name": "code_execution"}]
}
```

A container that has expired can't be reused; such a request returns an error.